For querying cap tables, grants, SAFEs, 409A valuations, financing rounds or waterfall scenarios, the Claude plugin marketplace lists a plugin made up of skills and hooks. Its name is Carta Cap Table, and its page is claude.com/marketplace/plugins/carta-cap-table. These six subjects come from the plugin's own marketplace listing, which says that it covers them "and more".